**Looking up the settings type for a single mouse action**

Noor is mapping API types into her team's internal client library for a hotel booking back office. She wants to know whether individual mouse actions have settings objects of their own and what those types are called.

They do. The Claude Messages API defines a config overrides object per tool for mouse tools in the `computer` toolset. Each is described as that one tool's config overrides, and the pairs are:

- `ComputerLeftMouseDownConfig` for `left_mouse_down`
- `ComputerLeftMouseUpConfig` for `left_mouse_up`
- `ComputerMiddleClickConfig` for `middle_click`
- `ComputerMouseMoveConfig` for `mouse_move`
- `ComputerRightClickConfig` for `right_click`

These names join `Computer`, the tool's name in capitalised words, and `Config`. Noor should keep them apart from the similarly named input and block types. For `mouse_move`, `ComputerMouseMoveInput` describes a call's input and `ComputerMouseMoveToolUseBlock` is the call itself, while `ComputerMouseMoveConfig` holds the overrides.